**What to give support when a resumable turn misbehaves**

Suppose an application continues a Claude turn across several requests, and one response comes back in a form that the developer did not expect. The debugging step for this case is to report that response to support, identified by its request ID. This applies to Resumable Messages, which is in beta and uses the `resumption-2026-10-08` header. Because the turn in this example involved more than one request, the developer picks the request ID of the unexpected response itself.